The 1-hour cache duration keeps the prompt cache alive longer than the default of 5 minutes. It matters for Claude Opus 5.6 because this model can be more likely to run long commands or tests, and the cache can expire while one is in progress. Use the 1-hour duration if your commands take longer than 5 minutes.